Commuters draft podcast scripts on the train, and tunnels cut the connection halfway through a reply. The app's Ruby developer wants a "try that again" button but isn't sure what survives the cutoff or whether anything retries automatically.

The app uses the SDK thread helper for message threads, a beta Messages API feature (header `message-threads-2026-08-12`) in which later requests carry only new messages. If a stream ends partway through a response, the helper keeps the finished blocks and any text that arrived. The next turn then sends the full conversation in a new create request.

The helper doesn't retry by itself. To resend the interrupted turn instead, the button should call `send_message()` with no messages (`Send()` in Go and C#, `send()` elsewhere). With a strict tool or a JSON output format, start a new thread that leaves out the interrupted response and ends with the last message sent.